Jonas undid a turn in Claude Code and got a result that looked inconsistent. Claude had run shell commands that changed two files. After the rollback, one file was restored and the other still held the new content.

The behavior follows a rule of `/rewind`, the Claude Code command for restoring code and conversation from a chosen prompt. What counts is whether Claude used its file editing tools on a file during the conversation.

- A file changed only by shell commands, such as one altered by a package install, is not rolled back.
- Once Claude has edited a file with its file editing tools, rolling back also undoes changes that shell commands make to that file afterward.

Jonas's restored file was one that Claude had edited first. The other had been touched by shell commands alone.